**Q: My Claude Code mod sends the same long style guide to the model on every call, with only the last line changing. Is there a way to avoid paying full price for that guide each time?**

Yes, with prompt caching. `$.model.complete`, the mods API method for sending a prompt to a model, supports the Claude API's prompt caching. The API caches the start of a request, called the prefix, up to a cache breakpoint that your mod sets.

Your case is the one it suits: every call begins with the same long static content, such as instructions or reference material. Put the style guide first, set a breakpoint at its end, and place the changing line after it. Later calls read the guide from the cache instead of paying the full input price. You mark the breakpoint with `cache: true` on a `{ text }` block, which requires Claude Code v2.1.292 or later.